Medium effort outscored high effort on one measured Claude model family, which contradicts the expectation that more effort always buys a better eval result. A separate measurement found a knee in the scores that a test of just the endpoint effort levels would not have revealed. Anyone searching model and effort combinations for lower cost should expect such shapes, and should not carry one family's results over to another. The relationship between effort level and score, the effort curve, is per model family and not always monotonic.